**Giving an agent database access while keeping the secret**

A developer who wants an agent on Claude Managed Agents to query MongoDB Atlas does not have to hand over the database credential, and no platform-level MongoDB integration is required. The secret can remain on the developer's side whichever connection is chosen. Three options meet that condition: a custom tool that runs host-side in the developer's application, a sandbox that the developer hosts, or Model Context Protocol access that the developer hosts. The Claude Cookbook names them host-side custom tool, self-hosted sandbox and self-hosted MCP.